`tools/tfcompat/README.md` is the document in the anthropics/terraform-provider-anthropic repository that describes tfcompat, the breaking-change check of the Anthropic Terraform provider. It covers two subjects: how the check works, and what the check cannot detect. The check it describes is the one that the `breaking-changes` CI job runs on every pull request to the repository.